**Troubleshooting: a repository error in a Managed Agents session**

*Symptom.* A beta Managed Agents session on the Claude API reports a problem with a repository.

*Find the error.* List the session's error events and read `error.type` on each:

```http
GET /v1/sessions/{session_id}/events?types[]=session.error
```

*Match the type to its cause.*

| `error.type` | What happened |
|---|---|
| `repository_authentication_error` | The repository host rejected the credentials, or it required credentials and received none. |
| `repository_forbidden_error` | The host refused access to the repository. |
| `repository_not_found_error` | The host reported the repository as not found. |
| `repository_checkout_error` | The requested branch or commit does not exist in the repository. |
| `repository_clone_error` | The repository could not be cloned. |

*Identify the repository.* All five errors carry `message`, `retry_status` and `repository_url`, and the last of these is a string or null. On `repository_authentication_error`, the field holds the URL of the repository that could not be cloned, and it is null when the repository could not be identified. Code that logs the URL has to accept a null value.

*Do not expect an authentication failure to end the session.* The `retry_status` field tells the client what to do next and has the type `retrying`, `exhausted` or `terminal`. For `repository_authentication_error` it is always `retrying`, because the session keeps running without the repository. A monitor that alerts only on `exhausted` or `terminal` will therefore miss this failure while the agent continues working.

*Where to look first.* An authentication error points to rejected or missing credentials, whereas a checkout error points to the branch or commit that was requested.